# Self-test: four true-or-false statements on OpenTelemetry in the Anthropic C# SDK

Decide on each statement before reading its answer. A span records one operation, and a tracer provider collects spans from the sources that it names.

**1. "A conversation ID for tracing is set through client options."**

True. `WithOptions` derives a client whose `OpenTelemetryRequest` carries the ID, and the calls for that conversation go through the derived client.

```csharp
var conversation = client.WithOptions(options => options with
{
    OpenTelemetryRequest = new() { ConversationId = "conv_42" },
});
var message = await conversation.Messages.Create(parameters);
```

**2. "The `OpenTelemetry` property on `AnthropicClient` is also where you pick a tracer provider."**

False. C# has no option for choosing a provider. The SDK's spans are delivered to all providers that call `AddSource` with `com.anthropic.sdk.csharp*`.

**3. "Content recording is switched on in the client's trace settings."**

True. Set `ContentMode`, nested under `OpenTelemetry` and `Traces`, to `OpenTelemetryContentMode.Content`.

```csharp
AnthropicClient client = new()
{
    OpenTelemetry = new() { Traces = new() { ContentMode = OpenTelemetryContentMode.Content } },
};
```

**4. "When an SDK call is made inside your own span, the SDK span and the Claude API span sit side by side under it."**

False. They nest. Your span holds the SDK span, and the SDK span holds the API span. Calling the SDK from within one of your spans is how Claude API spans are joined to your application's traces.

**Review tip.** Statements 1 and 3 involve two properties with similar names. `OpenTelemetryRequest` takes the `ConversationId`, while `OpenTelemetry` takes the `Traces` settings that include `ContentMode`.